**I'm setting up Code Review for our org. We have hundreds of repos, and the one I want isn't in the Add a repository list. Is something broken?**

Probably not; start by searching for it by name. When an Owner or Claude Ship admin sets up Claude Code's Code Review, the **Add a repository** dialog loads only part of a long list, so scrolling may never reach the repository you want.

If the search finds nothing, check access. The dialog shows a repository only when the Claude GitHub App can access it. Click **Install GitHub App**, found at the bottom of the dialog's GitHub organization filter menu when other repositories are listed, and grant the app access.